"The cleanup made it longer," a developer at a craft brewery reports. Hoping for faster first responses from a keg-inventory bot on the Claude API, she had run the `prompt-audit` subcommand of the `claude-api` skill over instructions, skills and tool descriptions written for older models. The one-line description of the delivery-lookup tool came back expanded.

That outcome is expected. A prompt audit does not always shorten a prompt, and it can lengthen a tool that was under-described. Since each uncached input token adds to time to first token on every call that sends it, the audit cannot be assumed to be a speedup.

She treats the resulting diff like any other latency change: time it, run the eval on her test set of inventory questions, and keep what holds up. Because it edits `system` or `tools`, it ships between conversations.